An individual spend limit on a Claude Team or seat-based Enterprise plan automatically pauses a member's usage credits once it is reached, and the pause lasts until the end of the month. The member then has to wait for their usage limits to reset before using Claude again. More generally, someone whose account is configured for usage credits and who exceeds a set spend limit cannot use Claude, Claude Cowork or Claude Code until the next billing period, or until the limits are adjusted.